An administrator at an architecture firm reset the logging setup, re-entered the server address, and left every content option unticked. Tool arguments still show up from an older Claude task in the cloud.

In Cowork's OpenTelemetry monitoring (Team and Enterprise plans), the **Clear** button removes the collector settings and the **Content capture** selection, the checkboxes that decide what events carry beyond metadata. When collector settings are saved again after **Clear**, no selection is saved yet. Until one is, a Cowork cloud session that started while a checkbox was selected can carry that content again, even though every checkbox is clear.

The fix is to save an empty selection. In **Organization settings > Data and privacy**, under **Monitoring**, the administrator clicks **Save with none selected**. The content is removed after the session next stops running. Not every organization has the checkboxes yet.